At a university research lab, the systems administrator, Hana, had already given Claude Code permission to use its Chrome integration next to the lab's centrally deployed tool servers. A graduate student still couldn't use it from the terminal, although the student's Claude Code version was new enough.

Hana had set `allowClaudeInChromeWithManagedMcp` to `true`. That managed setting, which requires Claude Code v2.1.282 or later, lets the built-in Claude in Chrome server run alongside a deployed `managed-mcp.json`. It does not override `deniedMcpServers`, the list of blocked MCP servers. Her managed settings still held an older entry:

```json
{
  "allowClaudeInChromeWithManagedMcp": true,
  "deniedMcpServers": [
    { "serverName": "claude-in-chrome" }
  ]
}
```

In terminal sessions, a `deniedMcpServers` entry for `claude-in-chrome` blocks the server even with the key on. To make Claude in Chrome available, Hana removes that entry and leaves the Boolean at `true`.